**Q: If my shell has an old `ANTHROPIC_API_KEY` lying around, the Claude SDK will just prefer my working `ANTHROPIC_AUTH_TOKEN`, right?**

No, the precedence runs the other way. When both environment variables are set, the API key wins over the token, and some older major versions of the Claude SDK send both headers. A stale key therefore produces 401 `authentication_error` even though your token is valid. Unset the variable you don't mean to use. Since you want the token, remove the key:

```bash
unset ANTHROPIC_API_KEY
```

In the opposite situation, where the API key is the credential you intend to use, unset `ANTHROPIC_AUTH_TOKEN` instead.